Only three keys may appear in the bot settings for Claude Code's PR Steward on github.com: `bot_authors`, `max_usd_per_pr`, and `allow_auto_merge`. Entries for bots follow the pattern `bot:renovate`, `bot_authors` can't hold more than 20 of them, and `bot:claude` must stay off the list. Those settings live in the `steward:` block of `.claude/skills/steward/SKILL.md`. Verify them, along with whatever fix the comment itself names, when a bot's pull request gets the comment `PR Steward can't read this repository's settings for bots`.